**`.github/scripts/check_workflow_hardening.py` and its exemption tables**

`.github/scripts/check_workflow_hardening.py` holds the exemption tables for the workflow hardening check in the anthropics/claude-code repository. According to the repository's `CLAUDE.md`, a job that cannot use the egress-firewall runner (`runs-on: ubuntu-24.04-firewall`) or cannot use auto permission mode (`--permission-mode auto`) is added to the matching table, together with the reason. One condition attaches to the table named `EXEMPT_FROM_AUTO_MODE`: a job listed there must set no permission mode at all. About the check itself, the file says, "Do not skip or weaken the check."